**`interrupt_receipt_v1`**

`interrupt_receipt_v1` is a value that can appear in the `capabilities` array of `SDKSystemMessage`, the TypeScript Agent SDK's system initialization message. When the Claude Code CLI advertises it, `interrupt()` resolves with a receipt of type `SDKControlInterruptResponse`. That receipt lists the messages that were pending at the moment the interrupt arrived. The `capabilities` array itself requires Claude Code v2.1.205 or later and is absent on earlier CLIs.